**`"sensitive": true` on a Claude Code plugin option**

The `sensitive` field belongs to an option under `userConfig`, the key in `.claude-plugin/plugin.json` where a Claude Code plugin declares values it needs from the user. It is meant for a token or a password. Setting it to `true` has two effects: the configuration dialog masks what the user types, and Claude Code stores the value in its credential store rather than in `settings.json`.

```json
"api_token": {
  "type": "string",
  "title": "API token",
  "required": true,
  "description": "Token for your team's API",
  "sensitive": true
}
```